**Q: I have a hunch that when I stuff my prompt with headers and bullets, I get headers and bullets back. Am I imagining it?**

Your hunch agrees with Anthropic's guidance. The article "Best practices for prompt engineering for 2026," published November 10, 2025, says in its advice for modern AI models that the formatting style used in a prompt may influence the AI's response style. The wording is "may," so the article presents this as a possible influence and not a guarantee.

Its practical advice is to match your prompt style to the output you want: "If you want minimal markdown, reduce markdown in your prompt." For someone who wants prose back, that could mean rewriting a bulleted prompt as ordinary paragraphs.